An application that executes custom tools for Claude Managed Agents without checking each call can end up running calls that were denied or that still await approval. The risk exists because the application runs custom tools itself. In this beta feature, each call carries a verdict of `allow`, `ask` or `deny`, which the application has to inspect first. That verdict is stored in `evaluated_permission`, named `EvaluatedPermission` in C# and Go and `evaluatedPermission` in Java and PHP.